Yoni Blumenfeld, CTO and Co-Founder at Sett, explained what his company wanted from an AI model for making playable ads, the interactive mini-games used to acquire mobile game players. In Anthropic's case study he said: "We needed a model that could go beyond pure logic to understand abstract concepts like 'taste' and create an end product that is genuinely attractive and fun for users."